**Questions and answers: members that a browser executor won't run**

The browser use tool of the Claude API is a client toolset. One `browser_toolset_20260801` entry in `tools` gives Claude member tools such as `navigate` and `screenshot`, and the application's own code, the executor, runs each call.

*How does an application turn a member off?*
It uses the entry's `configs` object, keyed by member name. A member's value may hold only `enabled` and `defer_loading`. The API answers with `invalid_request_error` when a key names no member, when a value has any other field, when enabled members disagree on `defer_loading`, or when every member ends up disabled.

*What should the executor do with a call to a member that is disabled or was never implemented?*
It returns an error result that names the member:

```json
{
  "type": "tool_result",
  "tool_use_id": "toolu_013h2Q55HcNwVyapSpy2s5ZG",
  "toolset_name": "browser",
  "is_error": true,
  "content": "Error: javascript_exec is not enabled in this environment."
}
```

*Does a refused navigation work the same way?*
Yes. An executor that turns down a URL because of its scheme sets `is_error: true` and sends text such as `Error: Navigation refused. Only http and https URLs are allowed.`

*Is there a special error format for browser calls?*
No. A failure is an ordinary error `tool_result` with four traits: `is_error` is `true`, the text says what went wrong, `"toolset_name": "browser"` is echoed, and the `browser_state` block that reports open tabs is left out.

*How much detail belongs in the text?*
Claude reads the message and adapts, so it should contain enough to act on. `Error: navigation failed` falls short. `Error: Navigation to https://example.com/status timed out after 30 seconds. The page may be unavailable.` supplies the URL, the cause and a likely explanation.